**Splitting a custom prompt on Amazon Bedrock, gateways, or with betas disabled**

An agent running on Amazon Bedrock, behind an LLM gateway, or anywhere else outside the Claude API and Claude Platform on AWS needs Claude Code v2.1.334 or newer before it can split its custom system prompt into cached static text and per-request text. The same minimum applies when pre-release capabilities are off, as they are under `CLAUDE_CODE_DISABLE_EXPERIMENTAL_BETAS=1`. Installing TypeScript Claude Agent SDK v0.3.334 or later meets the requirement, since those releases bundle a new enough Claude Code. The marker that makes the split is `SYSTEM_PROMPT_DYNAMIC_BOUNDARY`.